`toolPolicy`, the per-tool permission setting in a managed MCP server's entry in Claude Desktop on 3P, recognizes three values: `"allow"`, `"ask"`, and `"blocked"`. The app treats anything else as `"blocked"` for that tool and reports a configuration error. The value `"ask-session"` is one such case, so an administrator who wants Claude to prompt for the tool writes `"ask"` in its place.